**Keeping ongoing work together**

*I come back to the same budget review every week in Claude Desktop with Claude for Government, and I keep retyping the same guidance. Is there somewhere to keep all that?*

Use a project. Projects in Claude Desktop keep ongoing work in one place, and each one holds your instructions along with folders for Claude to read. For your budget review, the recurring guidance would go in the project's instructions. After that, you open the project and type what you need. On versions before version 4 where Cowork appears as a tab at the top of the sidebar, you'll find your projects on that tab.